Outside Python, TypeScript and Go, showing Claude Managed Agents text during generation means writing the reconciliation logic by hand against the SDK's generated event types. That code opens an entry on `event_start`, appends the text of each `event_delta`, replaces the preview with the buffered `agent.message` matched by `id`, and closes leftovers on `span.model_request_end`. Projects in those three languages can skip the manual work on live previews, because their SDKs bundle this accumulate-and-reconcile pattern as an accumulator helper.